**Changing an existing environment through the Claude API**

To alter an environment after it has been created, a developer sends a POST request whose path ends in that environment's ID. For the environment `env_011CZkZ9X2dpNyB7HsEFoRfW`, the request line reads:

```
POST /v1/environments/env_011CZkZ9X2dpNyB7HsEFoRfW
```

The ID fills the string path parameter `environment_id`, and the changes travel in the JSON body. The HTTP verb is POST. This operation belongs to the beta part of the Claude API and is named Update Environment.